**Reading the curl calls in the TRES Finance plugin's `tres-asset-balance-validation` skill, I see `-G` together with `--data-urlencode`. I assume that's to keep the wallet address out of the URL string. Correct?**

Yes, that is the stated reason: this Claude Code skill uses `--data-urlencode` with `-G` so that the wallet address is never shell-interpolated into the URL string. The DeBank key goes in an `AccessKey` header taken from the plugin's user config. The token balance request looks like this:

```bash
curl -s -G \
  -H "AccessKey: ${user_config.DEBANK_API_KEY}" \
  --data-urlencode "id=$WALLET_ADDR" \
  "https://pro-openapi.debank.com/v1/user/all_token_list"
```

The DeFi positions request has the same form, with `https://pro-openapi.debank.com/v1/user/all_complex_protocol_list` as the endpoint URL.